A real estate site generates listing descriptions with a script that nobody has touched in months. During a dependency review, a developer finds the model name hard-coded as `claude-opus-4-1-20250805` and wonders whether it is safe to leave.

It needs to change. On June 5, 2026, Anthropic announced the deprecation of Claude Opus 4.1, the model behind that ID, and scheduled its retirement on the Claude API for August 5, 2026. The deprecation was the advance notice, and the retirement date marks the scheduled end of the model's availability on the Claude API.

The migration target that Anthropic recommended in the announcement is Claude Opus 4.8. The developer replaces the old ID in the script's request with the new one, and searches configuration files for other copies of the old string:

```json
"model": "claude-opus-4-8"
```